**Q: How much call routing in Zoom Phone can an app manage with the classic `phone:master` scope?**

Quite a few routing objects appear in its API list, as given in the partner-built Zoom plugin of Anthropic's knowledge-work-plugins repository. For auto receptionists, `phone:master` (the classic OAuth scope for all sub accounts' Zoom Phone information) has Add an auto receptionist, Update an auto receptionist, Get auto receptionist IVR, Update auto receptionist IVR and Delete a non-primary auto receptionist. Shared line groups are covered by APIs such as Create a shared line group, and call queues by List call queue members and Update a call queue's policy subsetting. The scope also lists APIs for group call pickup objects, call handling settings and directory backup routing rules.